**An SSH host can't force its launcher on Claude Desktop sessions**

Naming a corporate launcher in an SSH host's managed settings isn't enough to send Code sessions from Claude Desktop on 3P through it. A device that skips the launcher has two possible outcomes. Claude Desktop may run the Claude Code engine directly on the host, with the device's inference credential or the user's AWS or Google sign-in there. Or, when the credential is of a kind refused on remote hosts, it declines the session from the outset. The skip happens on any device, managed or unmanaged, whose `claudeCodeProcessWrapperEnabled` is absent or `false`.